**Threat model: a compromised agent working for one customer**

Linked billing, a feature of Claude Platform OAuth (a Beta Service whose endpoints and behavior can change), gives every linked customer an OAuth access token that can bill only that customer. Assume that code inside an agent's sandbox has turned hostile, and consider what it would try.

| Attacker's goal | Control |
| --- | --- |
| Mint new tokens for itself | The sandbox never receives the refresh token. The back end refreshes and delivers each new access token. |
| Obtain another customer's token by claiming to be that customer | The back end works out the customer from the sandbox's own identity, such as its pod identity, and ignores any value that the sandbox sends. Only that customer's token is delivered. |
| Pose as your app or as one of your service accounts | The sandbox has no mounted identity token and can't reach a cloud metadata server. |
| Use the token for another of your user profiles | The API refuses with `400 invalid_request_error`. |
| Replay a token captured earlier | A few minutes after a refresh, the earlier access token gets `401 authentication_error`. |

The third row has the widest reach. An identity token or a metadata server could supply a JWT that matches your app's client authentication or one of your federation rules, and code holding that JWT could authenticate as the app or as a service account.

You can exercise the last two rows directly. Send a request with a customer's token that names a different user profile of yours and confirm the 400. Then refresh, wait a few minutes, resend with the earlier token and confirm the 401.

Read section 4.1(b) of the Linked Billing Beta Terms before running agents this way, and bring any question about it to your Anthropic account team.